**Hi! I read that a region is "required" for Bedrock now. Does that mean `aws_region=` became a mandatory argument?**

It didn't. What the `anthropic` Python SDK 1.x requires is that a region is available from somewhere. A bare call like this keeps working when the deployment supplies one:

```python
client = AsyncAnthropicBedrock()
```

The same goes for the synchronous `AnthropicBedrock()`. To check a given call site, look at where it is deployed: env files, Dockerfiles, deployment manifests and AWS profile config are the places that show whether `AWS_REGION`, `AWS_DEFAULT_REGION` or a profile region is set. If one demonstrably is, no edit is needed. If you can't tell, don't guess a region; flag the call site as needing `aws_region=` or `AWS_REGION`.